Claude Opus 4.8 reaches its best combination of performance and token efficiency in coding products with three measures. First, set the effort parameter, which trades capability against speed and token spend, to `xhigh` or `high`. Second, add autonomous features to the product, such as an auto mode. Third, cut the number of human interactions that users must provide, since Claude Opus 4.8 tends to spend more tokens in interactive settings, where it reasons more after user turns.